**Tutorial: a Ruby service on a VM gets its Claude API token from SPIRE**

Python and Go have mature SPIFFE Workload API clients. A service in another language, here Ruby on a virtual machine, can use the file-based method of Workload Identity Federation: it stores a JWT-SVID (a signed SPIFFE identity token) in a file, and the Anthropic SDK reads that file on every token exchange.

1. **Look up the SPIFFE ID.** Operators decide the path layout. VM and bare-metal workloads often follow `spiffe://<trust-domain>/host/<hostname>/<service>`, whereas spire-controller-manager's `ClusterSPIFFEID` resource defaults to `spiffe://<trust-domain>/ns/<namespace>/sa/<service-account>`. Copy what your registration entry really says.

2. **Pin the federation rule.** Put the full ID in `subject_prefix`, for example `spiffe://prod.example.com/host/vm01/reports`, and leave off the trailing `*` so that only this workload matches. A path prefix like `spiffe://prod.example.com/ns/inference/*` is for admitting everything registered under a namespace.

3. **Fetch as the right identity.** On VMs and bare metal, run the command as the user or process that the entry's `unix:` selectors match. The Kubernetes equivalent is a pod that meets the selectors and mounts the agent socket, entered with `kubectl exec`, for example.

4. **Write the token to a file.** The runtime's own Workload API client can do the fetch, or the CLI can:

```bash
spire-agent api fetch jwt \
  -audience https://api.anthropic.com \
  -socketPath /run/spire/sockets/agent.sock \
  -output json \
 | jq -r '.[0].svids[0].svid' > /var/run/secrets/anthropic.com/token
```

The JSON output is an array of the SVID response and the bundle response, hence `.[0]`. On a SPIRE version without `-output`, filter the default labeled output with `awk '/^[[:space:]]*eyJ/{print $1; exit}'`.

5. **Point the SDK at it.** Set `ANTHROPIC_IDENTITY_TOKEN_FILE` to that path, along with `ANTHROPIC_FEDERATION_RULE_ID`, `ANTHROPIC_ORGANIZATION_ID`, `ANTHROPIC_SERVICE_ACCOUNT_ID` and `ANTHROPIC_WORKSPACE_ID`.